Mei is writing an onboarding note for new editors at a publishing house. Her draft says, "Google charges us for the assistant on your laptop, so your chats go to Google." The administrator who set it up flags the sentence as wrong.

The house uses Claude Desktop on third-party (3P) mode, where the app routes model inference through a configured provider, and its provider is Claude Models on Google Cloud (Anthropic managed). Under that option Google Cloud bills the usage, so the first half of Mei's sentence holds. The conversations, however, are sent to Anthropic and governed by Anthropic's Commercial Terms of Service. Mei should name Google Cloud as the biller and Anthropic as the recipient of conversations. This option differs from Google Cloud's Agent Platform, a separate provider choice where Google Cloud governs data handling at the endpoint.